**Q: I read that Claude disagreed with the Twilio PM at times during his Feature Factory build, and that he liked it. Did I get that right?**

You did. Michael Carpenter, who built the Feature Factory development system with Claude Code, told Anthropic that the pushback surprised him. For him, the moments that mattered most were not perfect execution of instructions but the ones where Claude said, "this approach has three problems," followed by evidence from the codebase.

He also described Claude catching something he had missed: a check that tested for a property's existence when the property was always present, so its value needed checking instead. "That's not autocomplete," the Twilio Director of Product said. "That's a colleague with perfect memory and infinite patience." His account doesn't name the Claude model version.